**Q: I have it in my notes that You.com hooked an LLM up to the live web in 2021. Can you confirm the date?**

The date in your notes belongs to a different milestone. According to Anthropic's customer story on You.com, the company became the first to connect a large language model (LLM) to live web access in December 2022. That connection gave users up-to-date, verifiable responses with citations. The 2021 event was the earlier step: You.com became, by the same account, the first to integrate LLMs into a search context, starting with code generation for developer queries.